Priya maintains an internal dashboard for her company's Claude Enterprise organization. A ticket has arrived containing the ID of one group of staff, and she wants her script to pull up that single group's record instead of asking an administrator to read it out.

The Claude API covers this with the Get RBAC Group endpoint, which retrieves one RBAC Group by its ID. Her script sends a `GET` request to `/v1/organizations/rbac_groups/{rbac_group_id}`, putting the ID from the ticket where `{rbac_group_id}` appears:

```
GET https://api.anthropic.com/v1/organizations/rbac_groups/rbac_group_012rppKaSVsmTo6NqRDXQXNF
```

The call returns an `RBACGroup` object describing that group. Priya can use it because her company is on Claude Enterprise; the endpoint is available to Claude Enterprise organizations only.